**Why an event's span ID doesn't point at the tool span**

Lena builds dashboards for her company's Claude Code rollout. She assumed that the span ID on a tool's log entries would lead to the tool's own span, but her lookups land on other spans.

With Claude Code tracing (beta) on, an event carries the `trace_id` and `span_id` of the span that is active when the event is emitted:

- A `tool_decision` event carries the IDs of the call's `claude_code.tool.blocked_on_user` span, which covers the permission wait. This holds when a permission rule, the permission mode, an answer to a terminal permission prompt, or an Agent SDK `canUseTool` callback decides the call.
- A `tool_result` event in the main session, outside subagents and Code Mode, carries the IDs of the `claude_code.interaction` span, the turn's root.

To reach the `claude_code.tool` span itself, Lena joins on `tool_use_id`.